Show notes for a true-crime podcast are drafted by Claude Sonnet 5.5, yet one draft came from a model that the producer's code never names. The request had `"fallbacks": "default"` set.

A response from an unexpected model is a documented troubleshooting case for server-side fallback, a beta on the Claude API and Claude Models on Google Cloud (Anthropic managed) that retries a request after a safety-classifier refusal. With `"default"`, which needs the beta `server-side-fallback-2026-07-01`, the refusal's category selects the model. Anthropic sets that routing for each model and can change it. A model that the developer can't access is dropped with no error.

For control over which models may answer, the developer replaces `"default"` with a list of one to three entries. They run in order, and each must be a permitted fallback model of Claude Sonnet 5.5. Named entries also allow per-model settings such as `max_tokens`.